**Q: I've been planning on the assumption that engineers only get about two-thirds of their time for planned features. Is that in line with the roadmap-update skill?**

Yes. The roadmap-update skill in the Product Management plugin (GitHub repository anthropics/knowledge-work-plugins) cites a common rule of thumb that engineers spend 60-70% of their time on planned feature work, and two-thirds falls inside that range.

To estimate team capacity, the skill starts with the number of engineers and the time period. It then subtracts known overhead: meetings, on-call rotations, interviews, holidays and PTO (paid time off). It also factors in ramp time for new members of the team.